**Meridian demo: cost per completed task for three Claude models**

Claude Academy's Meridian demo, recorded in August 2026, ran 50 eval cases on three models, and all scored 100% with the revised prompt. Cost per completed task, which is run cost divided by correct answers, came out as follows at August 2026 standard prices:

| Model | Cost per completed task |
|---|---|
| Claude Haiku 4.5 | $0.0009 |
| Claude Sonnet 5 | $0.0025 |
| Claude Opus 5 | $0.0061 |

Haiku 4.5 was the lowest. Results will differ on newer models.